A used-car pricing agent pulls comparable listings one after another. Its author wrote a script that blanks out earlier listings at random once the chat gets long, leaving empty gaps with no explanation for Claude.

Tool result clearing replaces that script with defined behavior. The `clear_tool_uses_20250919` strategy, part of the context editing beta on the Claude API, activates when conversation context grows beyond the threshold the developer configures. The API then automatically clears the oldest tool results in chronological order, so the earliest listings go first. Each cleared result is replaced with placeholder text that indicates to Claude the result was removed.

To use it, the author sends the beta header `context-management-2025-06-27` and lists the strategy type under `edits` in `context_management`. The edit happens before the prompt reaches Claude, and the application keeps its full, unmodified history.